**Building a config allowlist. Are prefix checks on thinking blocks still beta, and which model strings are covered?**

The feature's status is stable. A prefix check is the test, run when thinking blocks are sent back to a Claude model with preserved thinking, of whether the content before each block is unchanged. These nine IDs are listed as supported:

```
claude-fable-5-2
claude-fable-5-1
claude-mythos-5-2
claude-mythos-5-1
claude-opus-5-6
claude-opus-5-5
claude-sonnet-5-6
claude-sonnet-5-5
claude-haiku-5-5
```

Fable, Mythos, Opus and Sonnet each appear in two versions, and Haiku appears only as `claude-haiku-5-5`. Being on the list doesn't mean identical behavior, since whether a failed check returns a 400 error depends on the model.